The unified Claude experience, which joins Claude chat and Claude Cowork for Claude Enterprise, runs agentic work in one environment that Anthropic manages. Anthropic says this gives an organization's security team central visibility and controls over that work. The full architecture is covered in the security best practices guide on the Anthropic Trust Center.